An estimator building a customer quote needs an outside supplier for one process and is waiting for purchasing to pick a winner. In Step 13, the supplier-quote-request skill in Claude for Manufacturing makes a recommendation with reasons for and against, on a page that leads with that recommendation and the next-step question. Its instruction is "Never award." The buyer makes the selection.

The skill writes the selection record, capturing who decided and when, only once the buyer states both a decision and their name. Until then it has recommended and nothing more. Because the estimator's sourcing event was triggered by a quote, the awarded bid then goes to the `quote-build` skill as a sourced outside-processing line, which is the piece the estimator was waiting for.